`validate-plugins/RELEASING.md` holds the SHA-pinning guidance for the plugin marketplace CI actions in the GitHub repository anthropics/claude-plugins-community, which its README marks as deprecated. The rule for anyone using `validate-plugins`, `bump-plugin-shas` or `scan-plugins` is stated as a requirement: "Consumers MUST pin `uses:` to a commit SHA." Inputs and outputs are documented separately, in the README that belongs to each action.